A small team runs a recipe-planning app whose backend has called the same Claude model for months. Their lead developer notices that newer models have come out and wonders whether the app could stop working before the next planning cycle.

The app uses Claude Opus 4.6, whose status on Claude Platform is "Active (legacy)". Legacy here does not mean switched off: the model is still available. It was released on February 5, 2026, and its retirement will come not sooner than February 5, 2027, so the team can keep sending requests to `claude-opus-4-6` at least until that date.

Anthropic does suggest considering a move to Claude Opus 5.6, which is the current Opus model. The team can schedule that migration as planned work, using February 5, 2027 as the earliest date on which Claude Opus 4.6 could be retired.